**My team's connector is already listed in Claude's directory. Is there any built-in way to see how it's actually doing, or am I stuck with my own server logs?**

There is a built-in view. Since Anthropic's June 8, 2026 announcement, connectors published in Claude's directory have a dashboard that shows how they perform across Claude product surfaces. Connector owners can use it to monitor, debug and improve their connectors. It covers adoption, errors and latency, and usage by product. The dashboard applies to connectors that are published in the directory, so your listed connector qualifies. It launched in public beta, and opening it requires Admin or Owner access on a Team or Enterprise plan, or, on Enterprise, a custom role delegated by an Owner.